# Comparison: Four Ways Scheduled Work Stops or Pauses

Scheduled tasks in Claude Desktop on third-party (3P) are saved prompts that run on a schedule on the user's device. Their work can halt in several ways, each with a different aftermath.

**The user pauses a project.** Available in version 20.3155.0 or later for projects that have a project chat, this holds the project's scheduled tasks until the user resumes it. Each task's **History** says that the project was paused. On resume, a one-time task more than a day overdue is turned off rather than run.

**Claude pauses its own task.** In the Code tab, from version 19.28495.1, an unattended run of a recurring task can pause that task without asking, whatever the permission mode. A notification goes to the user, and the task's page reads **Paused** with **By Claude**. Deny or ask rules for `mcp__scheduled-tasks__update_scheduled_task` remain in force. From version 20.12914.0, a Claude tab run in the **Auto** permission mode on macOS and Linux can do likewise if the safety classifier allows it.

**An approval times out in Code.** About 48 minutes without an answer leads Claude Desktop to deny the prompt, which stops the run. One case differs: for a connector tool that the user set to always need approval, denial comes at 45 minutes and the run carries on without that step.

**The app quits or updates.** Quitting isn't a reliable way to end work. In version 19.39161.0 or later, a run interrupted this way in the last 24 hours can pick up at the next start, even with nobody present. The same holds for tasks a user started in the Claude tab and for local Code sessions. The user must click **Stop** in the run, task, or session before quitting to keep it from continuing.